**Watching a CI run or deploy from Claude Code**

Waiting on a CI run or a deploy means checking an outside system repeatedly and responding once its status changes. Claude Code can take over that polling by re-running a prompt at intervals between turns, then acting on the new state. The feature that does this is loop, and it comes in two timing styles: a fixed interval or a self-paced one.